**Q: Priority Tier on Claude Fable 5.2: supported or not?**

Not supported. Claude Fable 5 runs on Priority Tier, but Claude Fable 5.2 doesn't, so this is one capability that you give up when you change the model name from `claude-fable-5` to `claude-fable-5-2`.

For an organization without a Priority Tier commitment, this difference needs no action. An organization that holds one has to plan capacity separately for the traffic that it moves to Claude Fable 5.2. Do that planning alongside a rate limit check: Claude Fable 5.2 has a rate limit of its own, distinct from the one that Claude Fable 5.1 and Claude Fable 5 share, and you should review it before production traffic moves over.